Anthropic's test impact analysis service, which selects the tests to run on each code change, received three quick fixes before it was redesigned. Sachin Malhotra's September 2026 article gives the lifespan of each one. A bigger machine lasted 70 days, sharding (splitting the service's state across workers) lasted 29 days, and daily restarts lasted less than a day.